**Decision guide: picking a Managed Agents self-hosted sandbox demo**

Anthropic's claude-quickstarts repository offers several starting points for running Claude Managed Agents sessions on infrastructure you control. Match your situation to one below.

**Many sessions need one large data set.** Start from `archil/`. Each session runs in an Archil persistent sandbox, a microVM created through the Archil Python SDK, with a 70 GB SEC EDGAR data set mounted as a shared disk. All sandboxes read that one copy in parallel, and each checks out its own `reports/<session>/` directory for writing.

**An agent's network access should change under supervision.** Look at `openshell-policy/`, which extends the NVIDIA OpenShell demo `openshell/` through its policy hook. A person signs a ceiling for each kind of agent. The agent begins with the least access, and OpenShell's prover decides every change as its network rules grow, are promoted and shrink. A kill switch, a ledger of every policy decision, and a record of allowed and denied connections are included.

**You want to pass your own tools to the runner.** The reference is `cloudflare-worker/`, a container-free webhook variant whose Durable Object runs the TypeScript `SessionToolRunner` over an in-memory filesystem with a stub `bash`.

**A webhook should start an SDK worker on a provider's compute.** For the Python SDK worker, choose `daytona/` (a FastAPI app, one Daytona sandbox per session) or `modal/` (one Modal Sandbox per session, with a per-session Volume at `/workspace`). For the TypeScript SDK worker, `vercel/` starts a Vercel Sandbox per session from a Vercel Function.

**Several sessions with memory share a host.** One container per session is the README's recommendation. Memory stores mount at a fixed path, so sessions on one unvirtualized machine would read and overwrite each other's memories.